Storage code in a film festival scheduling agent filters each of Claude's responses before the next request, keeping tool calls and discarding the reasoning as "debug noise".

That filter conflicts with how interleaved thinking, Claude's reasoning between tool calls, is used on the Messages API. When the app returns the next tool result, it sends Claude's previous response back whole as the assistant message, with any thinking blocks in it. In Python, with a model such as Claude Opus 5.6:

```python
messages.append({"role": "assistant", "content": response.content})
messages.append({
    "role": "user",
    "content": [{
        "type": "tool_result",
        "tool_use_id": tool_use_id,
        "content": result,
    }],
})
```

`tool_use_id` is the `id` of the `tool_use` block, and `result` is the tool's output. Caching is another reason for care: more thinking blocks sit between tool results, so dropping or clearing one invalidates more of the cache.